# How to call Claude from TypeScript with `@anthropic-ai/sdk`

These steps take an empty folder to a working Claude API call through the Anthropic TypeScript SDK.

**1. Have credentials ready.** Either export `ANTHROPIC_API_KEY` in your shell or sign in with the `ant` CLI by running `ant auth login`. The SDK reads the environment variable automatically, and it uses the CLI sign-in when the variable is not set. For that reason, the client in step 3 is built as `new Anthropic()` with nothing between the parentheses.

**2. Set up the project.** The npm package is named `@anthropic-ai/sdk`.

```bash
mkdir claude-quickstart && cd claude-quickstart
npm init -y
npm pkg set type=module
npm install @anthropic-ai/sdk
```

**3. Write `quickstart.ts`.** The call to `client.messages.create` is awaited, and it receives the model, `max_tokens` and the list of messages.

```typescript
import Anthropic from "@anthropic-ai/sdk";

const client = new Anthropic();

const message = await client.messages.create({
  model: "claude-opus-5-6",
  max_tokens: 1000,
  messages: [
    { role: "user", content: "Suggest three names for a bakery." }
  ]
});

for (const block of message.content) {
  if (block.type === "text") {
    console.log(block.text);
  }
}
```

A response's `content` is made of blocks, each with a `type`. The loop logs `block.text` only where that type is `"text"`.

**4. Run the file.**

```bash
npx tsx quickstart.ts
```

Claude's reply appears in the terminal. To ask something else, change the `content` string of the user message and repeat the last command.